Three hundred lines of a pet-sitting marketplace's backend do nothing but shuttle data: spot that Claude wants a function, call it, wrap the output, append messages, and send again. Bugs keep appearing in that plumbing rather than in the sitter-availability logic.

This code is a hand-written loop around the `tool_use` stop reason, which the Claude Messages API returns when Claude is calling a tool that the application needs to run. For most tool use implementations, the tool runner is the recommended choice over such a loop. It handles three jobs automatically: it executes the tools, formats their results, and manages the conversation. Those are the same jobs that the marketplace's loop performs by hand, so adopting the tool runner leaves the team with the sitter-availability functions themselves to maintain.